An install count of 42,241 appeared on the claude.com marketplace listing for a Claude Code plugin that turns coding sessions into interactive learning. That plugin pauses at meaningful decision points so that the user writes part of the code, and it adds brief educational explanations in insight blocks. Its name is Learning Output Style.